**The agent saved without complaint, so why does starting a Claude Managed Agents session give me a 400 about its allowed domains?**

Check the environment's networking mode. In a cloud environment with `limited` networking, session create and session update perform an extra validation: each enabled web tool's `allowed_domains` is compared with the environment's `allowed_hosts` list. An entry on `web_search` or `web_fetch` that isn't within `allowed_hosts` fails the request with a 400 error.

Either add the host to `allowed_hosts` or drop it from `allowed_domains`. Watch the matching: an `allowed_hosts` entry names one exact host unless it begins with `*.`. The tool entry `docs.example.com` fits within `["docs.example.com"]` or `["*.example.com"]`, but not `["example.com"]`. Self-hosted environments and `unrestricted` networking do not limit these tools.